Five minutes (`5m`) separate the `iat` and `exp` claims of an agent token issued by a self-hosted Claude Managed Agents server, unless you configure another duration. The allowed range runs from `limits.mcp_call_timeout` plus `1m` up to `15m`. Once sent, a token keeps working until its `exp` arrives. To choose a different duration, set `agent_identity.token_lifetime` in the settings file; its environment variable is `CMA_AGENT_IDENTITY__TOKEN_LIFETIME`.